**Q: My reading backlog has gotten out of hand, honestly. What does the Readwise plugin for Claude claim it can do about a messy library?**

A: The plugin's listing in the Claude marketplace speaks to this directly. It says that with the exposed tools, meaning the named operations the plugin makes available to Claude, "you can trivially triage your library, organize your library, and give Claude access to every word of everything you've read." That amounts to three claims: triage, organization and full-text access for Claude. The word "trivially" is the listing's own description. The library in question is your collection of Readwise highlights and Reader documents.